A corporate yoga instructor has drafted four emails to an HR director, all titled "Wellness for your team." She has also padded the opener to come in just under its length limit.

The outreach-composer skill in Anthropic's Small Business plugin would change both. It says to vary subject lines, because four messages with the same subject stack into one thread that reads as nagging. Each subject should reflect that message's angle, so an email about a similar customer's result gets a different subject from the close-out.

On length, the skill gives each message a ceiling, a maximum word count such as 120 words for the first cold message. Its rule is "Ceilings are ceilings, not targets." A 40-word message that says the thing outperforms a 118-word one that circles it, so the instructor should cut the padding.